**Q: What can we change live from the bootstrap server on Claude Desktop 20.24353.0?**

In Claude Desktop 20.24353.0 or later, more changes from your bootstrap server, the endpoint that returns each user's configuration, need no restart, unless the response also changes a setting that does:

- `organizationInstructions`, `defaultModel`, or `disabledBuiltinTools`
- `isLocalDevMcpEnabled`, `isDesktopExtensionEnabled`, or `isDesktopExtensionSignatureRequired`
- `sshHostAllowlist`, unless you remove the key or empty the list
- The sensitivity labels of the local Microsoft 365 connector
- Many changes to managed MCP servers

Watch for one case: if you turn off local MCP servers or extensions while a Code session has work running, the app still asks for a restart. These changes join the ones that earlier versions already applied without a restart, such as the banner.